A Claude Code mod is a set of JavaScript or TypeScript functions, packaged in a plugin, that Claude Code calls in its own process. It can change tool calls, prompts, commands, turns, and what the interface draws. Compared with a settings hook, a skill, or an MCP server, a mod is the right pick when you want a pane, a band above the prompt, a custom command, or the ability to rewrite an event.